Most people, Anthropic believes, will get the benefits of AI by way of companies building on top of models, and not from the models alone. From that view Anthropic concludes that close partnership with founders and developers is central to its mission. The company gave this belief, on October 6, 2026, as its reason for creating a program for founders building on Claude, which it calls Claude Startups.